Giving up about 9 points of accuracy cut the cost per attempt to about two fifths of what Claude Opus 5.5 cost at its default effort, on Anthropic's internal agentic-coding benchmark. The cheaper result was 77.8% for $0.33 USD per attempt, reached by a single model without an advisor. That model was Claude Sonnet 5.5 at its default effort of `high`.